**We're writing a pipeline job that swaps in fresh secrets for the services Claude calls from Slack. Anything it should do before pushing the new value?**

Read the credential first. A Claude Tag Bundle credential's hosts and settings, including any token endpoint, apply to the new secret once you rotate it, and someone else might have changed them since you last looked. With the Claude Tag API (beta, Claude Enterprise only), fetch the credential in Python by its own ID and its Bundle's ID:

```python
import anthropic

client = anthropic.Anthropic()

credential = client.beta.organization.claude_tag.bundles.credentials.retrieve(
    "apc_01SvpyRQK3nN6eH9uhRA7n1q",
    bundle_id="capp_011CZkZjLP1cWxj5EtMmdgbq",
)
```

Compare the returned hosts and settings with the values you expect, and send the new secret only when they match.